A three-person team building a hotel booking assistant has different needs in the same week. One engineer wants to try requests from a terminal, another is writing the backend service, and the third wants workspace setup kept in version control. They wonder whether they have to write all of these tools themselves.

Anthropic provides four kinds of official tooling for building with the Claude API. The `ant` CLI is a command-line tool for shell scripting and interactive use, which suits the terminal work. Client SDKs are general-purpose Messages API clients, which suit the backend. The `anthropics/anthropic` Terraform provider manages Claude Platform resources such as workspaces and agents as code. The fourth kind, libraries and integrations, covers packages and compatibility layers that expose Claude inside another framework's API surface, for code already written against that framework.